**I upgraded my SDK and the harness gate didn't notice. Bug?**

That can be expected behavior. The harness-integrity gate in the eval scaffold used by `/claude-api hillclimb` hashes the runner, any lockfile beside it or in the directory it is run from, and the files named in `_state.json.harness_paths`. It does not cover `node_modules/`, interpreter versions, or SDK versions. Other files are also outside its view unless they are listed in `harness_paths`. An upgrade that leaves all the hashed files untouched therefore passes without the exit code 2 that signals a mismatch. To keep dependencies stable, pin them with a lockfile and install with `npm ci`.